**Q: Once a permission prompt gets relayed to my phone, the terminal is locked out until I respond remotely, right?**

No. During permission relay, where a two-way Claude Code channel server forwards a tool-approval prompt to a chat app, the local terminal dialog stays open the whole time. If someone at the terminal answers before the remote verdict arrives, Claude Code applies the terminal answer and drops the pending remote request. Suppose Claude asks to run a `Bash` command and a colleague denies it at the keyboard while you are still typing on your phone: the denial is what counts.

Channels, which are MCP servers that push events into a session, are in research preview and need explicit enabling in Team and Enterprise organizations.